"What has to be true on our side first?" asks the operations lead of a company that makes a board-game rulebook editor. Publishers have asked to cover the editor's Claude usage from their own Claude organizations, and she wants the prerequisites before assigning an engineer.

The feature that moves those charges is Linked billing, in beta on the Claude API. It has two requirements for the company offering it:

1. **How the company pays Anthropic.** Its own organization has to pay Anthropic directly, with either prepaid credits or invoiced billing.
2. **How publishers connect.** Linked billing belongs to Claude Platform OAuth, so it operates through an OAuth app that the company registers for the rulebook editor. Publishers link their organizations to that app.

She should also note that Claude Platform OAuth is prerelease software: endpoints, parameters, and behavior can change, and it might not be suitable for production use.